The homepage of Jonas's bike shop opens with a huge sunset photo full of orange and purple, yet his header and buttons are all navy and white. He would like his reports in the shop's real colors, not the sunset's.

The smb-onboard skill, which runs onboarding in Anthropic's Small Business plugin, covers this under brand token extraction, the step that collects a business's colors and font from its site. It tells Claude to pull the two or three colors that actually recur across the site, usually visible in a header, a button or a logo background, along with any font-family declared in the page's own stylesheet. Claude is to extract only what is structurally present in the site's own CSS or repeated markup, and not to invent a palette from a single photo. By that rule, navy and white qualify and the sunset does not.